# One session, call by call: following coordinates through a Python desktop driver

This trace follows an agent on `claude-opus-5-6` that uses the computer toolset (beta) in the Python SDK. The driver, meaning the subclass of `BetaAbstractComputerToolset20260801` that operates the desktop, returns 1280x720 screenshots of a 2560x1440 display. Because those sizes differ, it carries two converters:

```python
SCREENSHOT_SIZE = (1280, 720)
DISPLAY_SIZE = (2560, 1440)

def to_display(coordinate: list[int]) -> tuple[int, int]:
    x, y = coordinate
    width, height = SCREENSHOT_SIZE
    # range check omitted here; a real driver refuses out-of-range points
    return x * DISPLAY_SIZE[0] // width, y * DISPLAY_SIZE[1] // height

def to_screenshot(x: int, y: int) -> tuple[int, int]:
    width, height = DISPLAY_SIZE
    return x * SCREENSHOT_SIZE[0] // width, y * SCREENSHOT_SIZE[1] // height
```

**Call 1, `zoom`.** The `region` has corners at (100, 50) and (400, 250). Both are pixels of the full screenshot, and the SDK delivers them unaltered. The driver applies the same factor it uses for points and captures display pixels (200, 100) to (800, 500).

**Call 2, `left_click` with `coordinate` `[640, 360]`.** The last image returned was the zoomed one, but this point still belongs to the full screenshot. `to_display([640, 360])` yields `(1280, 720)`, and the driver clicks there. A `start_coordinate` would go through `to_display()` in the same way.

**Call 3, `cursor_position`.** Suppose the pointer now sits at display pixel (1501, 903). The answer must go back in screenshot pixels, so the driver calls `to_screenshot(1501, 903)`. Floor division drops the fractions and gives (750, 451).

**Call 4, `left_click` with no `coordinate` and `text` set to `"shift"`.** Nothing is converted, because a click without a point happens wherever the cursor is. The same rule covers a scroll. The `text` field names a modifier, so the driver holds Shift while it clicks.